A Claude Team upgrade, coming from either Max or Ultra, has two consequences for included Claude API credits. The Console organization's link to the Max or Ultra plan comes to an end. The team's credits then have to be claimed by a Team owner, who can do so only after the Team plan has been active for 7 days.